`"summarized"` is the `display` value that makes thinking blocks readable in the Claude Messages API. A thinking block is the part of a response that holds Claude's reasoning ahead of the answer, and its text is hidden by default. With this value, each block's `thinking` field carries a summary, never the raw thinking. It serves two purposes: debugging a prompt and showing users how Claude reasoned. In the Python SDK:

```python
response = client.messages.create(
    model="claude-opus-5-6",
    max_tokens=16000,
    thinking={"type": "adaptive", "display": "summarized"},
    messages=[{"role": "user", "content": "Why does my loop skip the last item?"}],
)
```